**Q: Image from a connector, attached on a phone: checked or not?**

It is checked. File checks (beta for Claude Enterprise) send upload details to your AI security server, and they cover files that a member attaches from a connector when those are stored as files, such as images. They also cover files attached in a chat, including a chat in the unified Claude experience, or in a project. Coverage extends to Claude Desktop and the mobile apps.

Keep three limits in mind. A plain text or code file that the app reads itself is an exception. The new version of projects isn't checked, or isn't always checked. Any upload that isn't listed as covered might not be checked.